**Running a self-hosted worker from a Java, Ruby, PHP, C# or Rust shop**

A team working in Java, Ruby, PHP, C# or Rust finds no worker helper in its SDK for a `self_hosted` Claude Managed Agents (beta) environment. It can use the `ant` CLI (`ant beta:worker poll`) or build the worker in Python, TypeScript or Go, the only SDKs that include `EnvironmentWorker` and the poller. Neither route applies on Claude Models on Google Cloud (Anthropic managed), which needs a worker you write yourself.